The session runtime SKU is the billing item for time in Claude Managed Agents. Its rate is $0.08 USD per session-hour, and its meter tracks how long a session holds the `running` status, measured to the millisecond. For these sessions it stands in for the container-hour billing of code execution, so no container hours are added on top. On Amazon Bedrock, AWS bills the sessions and this rate doesn't apply.